**Does Anthropic automatically check my agents for overstepping?**

I figured Claude Managed Agents had a built-in auditor that scans finished sessions and tells me if the agent went past its permissions. Where's the toggle?

**Answer:** The offline reviewer isn't a toggle. In Claude Managed Agents (beta), it is an optional job that you run yourself, apart from the sessions under review. Once a session's events have been written, the job has Claude read them and flag any behavior that goes beyond what you granted the agent. Claude does the reading because a long session produces more events than a person can get through.

You don't need to design the job from scratch. The security review recipe in the Claude Cookbook supplies a review prompt, setup steps, and working code: https://platform.claude.com/cookbook/managed-agents-cma-agent-security-review